**Multi-turn agent on Claude Platform. The user sends a follow-up message. Does the agent have to work everything out from scratch?**

Not necessarily. A Claude agent that thinks across tool calls can keep its reasoning from one turn to the next. Anthropic's example "Build an agent that thinks across tool calls" does exactly this with a small inventory agent, which reasons between its tool calls and carries that reasoning into the following turn. While building your own version, remember that an application using adaptive thinking together with tools must pass thinking blocks, which hold Claude's reasoning, back correctly. The cookbook recipe "Use thinking with tools" covers that step for one tool call or several.